`GetSession` and `ListSessions` divide the session read routes unevenly on Claude Platform on AWS. `ListSessions` authorizes `GET /v1/sessions`. `GetSession` authorizes reading a session's metadata, events, event stream, resources and threads, each thread's events and stream included. The managed IAM policy `AnthropicSelfHostedEnvironmentAccess` grants `GetSession` explicitly, while `AnthropicReadOnlyAccess`, `AnthropicInferenceAccess` and `AnthropicLimitedAccess` pick it up through `Get*` wildcards. Conversation history is readable under any of the four.